The first request to a bike-share support agent and the second one go through the same helper: start listening, then post the rider's text. After the developer swaps in sturdier client code, the helper exits instantly on the second request and a reported flat tire is never logged.

The sturdier code is the TypeScript reference custom tool loop for Claude Managed Agents (beta sessions API, `@anthropic-ai/sdk` 1.19.0 or later). On start it reads the session history, and it ends at once if the last turn there is over. With the rider's first issue resolved and nothing new sent yet, it had no work to do.

The fix is to send the `user.message` with `client.beta.sessions.events.send` first and start the reference loop afterward. The simpler streaming loop requires the reverse order: open `client.beta.sessions.events.stream(session.id)`, then send the `user.message`. A helper shared by both loops therefore needs a different sequence for each.